**How to take a change to the MCP Apps specification through approval**

MCP Apps is the official extension for interactive user interfaces over the Model Context Protocol (MCP), maintained by the MCP Apps Working Group (WG).

1. **Read the current text.** The specification is in the `specification` folder of the GitHub repository `modelcontextprotocol/ext-apps`. The WG's work on it, and on related SEPs (MCP proposals), falls under the `io.modelcontextprotocol/ui` namespace.

2. **Check that the change is not a core change.** If it alters base MCP semantics, transports, or lifecycle, the MCP Apps WG cannot decide it. Such a change goes through the SEP process and is owned by the relevant group or the Core Maintainers.

3. **Find the venue for discussion.** The tri-weekly Working Session runs for 60 minutes on Wednesday at 08:00 Pacific and covers specification review, roadmap discussion, and app/host feedback. Sessions appear on the MCP community calendar under the tag `#mcp-apps-wg`, and calendar entries link to the public agendas and notes. The Discord channel is also named `#mcp-apps-wg`.

4. **Expect triage by the Leads.** WG Leads prioritize proposals autonomously. They also triage and close in-scope SEPs on their own authority, but they must document the rationale.

5. **Identify the approval path.**
   - Technical design within scope is settled by WG consensus.
   - An additive spec change needs WG consensus and then Core Maintainer approval.
   - A breaking or fundamental spec change needs WG consensus, then Core Maintainer approval plus wider review.
   - An expansion of the WG's scope requires Core Maintainer approval.

WG consensus alone does not finalize a specification change, even an additive one.